**No extension needed when a user grants access interactively**

If a person is present and interactively authorizes an MCP client to reach a Model Context Protocol (MCP) server, there is no extension to add. Neither OAuth Client Credentials nor Enterprise-Managed Authorization is required for that standard case. The recommended choice is the authorization framework that already comes with the core MCP specification.